The international-expansion skill in Anthropic's claude-for-legal employment-legal plugin sets a granularity rule for its expansion tracker, the YAML file that lists open work for a country. Claude is told to "generate one open item per action identified across Steps 2-4" and not to collapse multiple actions into one item. The skill's stated reason is that "each item should be completable and attributable to a single owner."